The Notra plugin for Claude lists tools covering projects, schedules, event triggers, skills, integrations and chats. Projects, schedules, event triggers and skills each have a create tool and a delete tool. Integrations have a GitHub-specific create tool and a delete tool, and chats have `create_chat`.

```
create_project
delete_project
create_schedule
delete_schedule
create_event_trigger
delete_event_trigger
create_skill
delete_skill
create_github_integration
delete_integration
create_chat
```